`/rooms/content/background` is the prefix under which the Zoom Rooms Content API manages the background image library. The Zoom plugin for Claude (anthropics/knowledge-work-plugins) lists its endpoints in its Rooms reference. `/contents` lists library contents, and a single item at `/contents/{contentId}` can be fetched or deleted. `/defaults` lists the default contents. `/folders` lists or adds folders, and `/folders/{folderId}` gets, updates or deletes one.

```
GET                  /rooms/content/background/contents
GET, DELETE          /rooms/content/background/contents/{contentId}
GET                  /rooms/content/background/defaults
GET, POST            /rooms/content/background/folders
GET, PATCH, DELETE   /rooms/content/background/folders/{folderId}
```